An engineer at a bike-share operator is drawing up a table of every setting on the team's self-hosted Claude Managed Agents server, with a column for the matching environment variable. The secret manager rows fill up quickly, but the two sign-in rows stay blank.

The blanks are correct. `auth.issuers` and `auth.refuse_server_api_key`, the single sign-on settings, have no variable and go only in the YAML settings file.

Every `secret_store` setting has a variable. Its name is `CMA_` plus the key in uppercase, with `__` replacing each dot:

| Setting | Variable |
| --- | --- |
| `secret_store.address` | `CMA_SECRET_STORE__ADDRESS` |
| `secret_store.kubernetes.role` | `CMA_SECRET_STORE__KUBERNETES__ROLE` |
| `secret_store.approle.secret_id_file` | `CMA_SECRET_STORE__APPROLE__SECRET_ID_FILE` |

Underscores inside a key name, as in `secret_id_file`, stay single. With Docker Compose, don't set a variable for a setting that belongs in the settings file unless the self-hosted setup instructions say to.